**Receiving `Security alert: new trusted device added to your Claude account`**

An email with the subject `Security alert: new trusted device added to your Claude account` means a browser, phone, or desktop app just enrolled for access to Claude Code Remote Control sessions. A recipient who doesn't recognize the sign-in should revoke that device. The absence of the email doesn't prove nothing enrolled, because certain browsers using a device-bound sign-in enroll without sending it. The message is the enrollment notice of Trusted Devices.